Telling the vendor is the one action left to a company that Anthropic approved through a vendor's link and that wants Covered Models, the models that require data retention, to run under the vendor's Legacy zero data retention. No terms have to be accepted. The vendor then moves the company's Claude requests, and nothing applies until that move happens, which is why the company should check with the vendor on completion. This arrangement, which excludes Cyber Verification Program requests, is called the data retention exemption.